# On-call runbook: the Friday scan result is missing

Use these steps when a Claude Managed Agents scheduled deployment (beta, header `managed-agents-2026-04-01`) should have started an agent session and no output has appeared. The commands use the Python SDK.

**Step 1. Start from deployment runs.** A trigger can fail before a session exists, for example when the `environment` resource is archived or session creation hits a rate limit. Each attempt leaves a deployment run record, which reports success or failure independently of the session lifecycle.

**Step 2. Print the history.** Each line shows a creation time followed by either a session ID or an error type.

```python
for run in client.beta.deployment_runs.list(
    deployment_id=deployment.id,
):
    print(run.created_at, run.session_id or run.error.type)
```

**Step 3. Narrow to failures.** Adding `has_error=True` returns only runs with errors.

```python
for run in client.beta.deployment_runs.list(
    deployment_id=deployment.id,
    has_error=True,
):
    print(run.created_at, run.error.type, run.error.message)
```

**Step 4. Paste the failed run into the incident notes.** A failed run looks like this:

```json
{
  "type": "deployment_run",
  "id": "drun_01abc124",
  "deployment_id": "depl_01xyz",
  "trigger_context": { "type": "schedule", "scheduled_at": "2026-05-09T00:00:00Z" },
  "session_id": null,
  "error": {
    "type": "environment_archived_error",
    "message": "environment `env_01abc` is archived"
  },
  "agent": { "type": "agent", "id": "agent_01ghi789", "version": 3 },
  "created_at": "2026-05-09T00:00:01Z"
}
```

Note the slot in `trigger_context.scheduled_at`, the agent's `id` and `version`, and the resource named in `error.message`. Here the null `session_id` confirms that no session was created, and the message points to `env_01abc`.

**Step 5. Check the deployment's state.** An archived environment is an unrecoverable session-creation error, so the failed trigger also pauses the deployment. A `session_rate_limited_error` is recorded without a retry, and the schedule tries again at its next occurrence.